**Linked billing: seven ways a connection ends**

A connection in Linked billing (Claude Platform, beta) has seven possible endings, and only the first two email the customer's Admin and Billing members:

1. The customer unlinks the app.
2. The app's back end ends the connection through the API.
3. An Admin of the developer's organization unlinks the customer in the Console.
4. The back end reuses a refresh token more than 30 seconds after its first use.
5. The approving test user is removed from **Test users**.
6. The customer approves again with other scopes, and a new connection keeps them linked.
7. The app is deleted.